A team planning to automate support chat with Claude needs answers to two separate questions: does Claude carry out its tasks well, and does the business benefit from deploying it? Both call for numbers and goals that can be checked, for example 95 percent of replies staying on topic, or 70–80 percent of inquiries resolved with no human involved. The developer settles these targets with the support staff and writes detailed evaluations around them ahead of implementation. This planning step is known as establishing success criteria.